**Who can enable the connector domain restriction in Claude? Any prerequisites?**

The setting, named "Restrict verified-domain connectors to your enterprise," is part of the Claude Enterprise plan. It blocks Claude accounts outside your organization from connecting supported services with an email address on your verified domains. Three kinds of roles have access to it:

- Owners
- Primary Owners
- Custom roles with the Identity & Access permission set to Manage

The prerequisite is domain verification. Your Enterprise organization needs at least one verified domain before anyone can turn the setting on, so verify your domain first if that hasn't been done.